The `session.status_*` events in Claude Managed Agents (beta) describe four states. `session.status_running` means the agent is actively processing. `session.status_idle` means it finished the current task and is waiting for input, and its `stop_reason` tells why it stopped. `session.status_rescheduled` follows a transient error, with the session retrying automatically. `session.status_terminated` says the session ended, through either an unrecoverable error or archiving.